**Custom connector**

A custom connector is an MCP server that you add to your own Claude account by its URL. An MCP server is a program that gives Claude tools to call. A developer can add their server this way once it has a public URL. An address such as `http://localhost:3000/mcp` doesn't qualify, because Claude connects to connectors added by URL from Anthropic's infrastructure over the internet, whether on claude.ai, in the Claude desktop and mobile apps, or in Cowork.